**Why isn't `message.Content` just a string?**

*After `await client.Messages.Create(parameters)` in the Anthropic C# SDK, I expected to assign `message.Content` to a string variable. What am I missing?*

`message.Content` is a collection of blocks, so you iterate over it and pull out the ones that are text. Each block has a `TryPickText` method with an `out` parameter. Use the call as an `if` condition, and inside the branch read the `Text` property of the text block that it gave you:

```csharp
var message = await client.Messages.Create(parameters);

foreach (var block in message.Content)
{
    if (block.TryPickText(out var textBlock))
    {
        Console.WriteLine(textBlock.Text);
    }
}
```

Here `client` is an `AnthropicClient` and `parameters` is your `MessageCreateParams`. The string that you wanted is `textBlock.Text`; replace `Console.WriteLine` with whatever your application does with Claude's reply.